**Identical messages, different model**

Two consecutive Claude API calls replay the same earlier messages and `thinking` blocks, the first to Claude Fable 5.1 and the second to Claude Fable 5. Has the conversation been edited? For the prefix check, which tests that content before a block is unchanged, the answer is no, so the switch by itself never fails it. Readability is judged separately by the model check. The reason lies in what the conversation record leaves out: the request's `model` field.